An app using the beta feature signing in with Claude can have a random value of its choice echoed in the ID token. It adds the value, up to 512 characters long, to the authorization request, and `auth.claude.com` includes it in the token for the app to verify. Sending it is recommended, and checking it is expected whenever it was sent. The parameter is named `nonce`.